**Lecture notes: three values of `inference_geo` and what each one selects**

The usage report of the legacy Usage and Cost API, `/v1/organizations/usage_report/messages`, has a dimension named `inference_geo`. It tracks data residency controls, so a Claude Console organization can verify geographic routing across its traffic. Admin API credentials are required, and new integrations should use the Usage and Cost Analytics API (beta).

*The overview.* Grouping on the dimension shows every value at once. This request gives one week, day by day, split by geo and by model:

```bash
curl "https://api.anthropic.com/v1/organizations/usage_report/messages?\
starting_at=2026-02-01T00:00:00Z&\
ending_at=2026-02-08T00:00:00Z&\
group_by[]=inference_geo&\
group_by[]=model&\
bucket_width=1d" \
  -H "anthropic-version: 2026-10-21" \
  -H "x-api-key: $ANTHROPIC_ADMIN_KEY"
```

*The closed set.* The filter form, `inference_geos[]`, accepts `global`, `us` and `not_available`. The `speeds[]` filter for fast mode is built the same way, with `standard` and `fast` as its valid values.

*The odd one out.* `not_available` reflects the age of a model. Models released before February 2026, meaning those prior to Claude Opus 4.6 and Claude Sonnet 4.6, have no support for the `inference_geo` request parameter, and their usage carries `"not_available"`. That makes the value a handy selector: `inference_geos[]=not_available` targets those older models without listing them by name.

*Narrow, then split.* A filter and a grouping work in the same request. Replacing the line `group_by[]=inference_geo` with `inference_geos[]=us` produces `inference_geos[]=us&group_by[]=model&bucket_width=1d`, a daily per-model report limited to the `us` geo.